**Tokens or dollars: choosing an endpoint for Claude API reporting**

A question measured in tokens, such as how much input and output an organization consumed, calls for token-level data that can be grouped flexibly, and the Messages Usage API supplies it. A question measured in US dollars, such as what each service cost, calls for financial data with service breakdowns, which comes from the Cost API. Priority Tier is an exception: its usage shows up in the first, but its costs are never in the second. Together these are the main endpoints of the Usage & Cost Admin API.